**Zoom Video SDK for Web: what goes into `client.init()`, and where's the HD switch?**

`client.init()` takes three parameters, according to the video-sdk skill of the partner-built Zoom plugin in Anthropic's knowledge-work-plugins repository. The first, `language`, is a language code such as 'en-US' or 'zh-CN'. The second, `dependentAssets`, names the place from which the SDK's assets are loaded, such as `'Global'`. The third, `options`, holds optional settings.

```javascript
await client.init('en-US', 'Global', { 
  patchJsMedia: true,
  // webrtc: true  // Optional: Enable WebRTC mode for HD
});
```

The HD setting is `webrtc: true` in the options object, which enables WebRTC mode for HD. It is optional, and the skill's example leaves it commented out. Here `client` is the object returned by `ZoomVideo.createClient()`.